**Q: If I ship an MCP server with my Claude Code plugin, users have to launch it themselves before it works, right?**

No, they don't. The plugin-structure skill in Anthropic's plugin-dev plugin says that a plugin's MCP servers start automatically when the plugin is enabled, and that they integrate with Claude Code's tool system. Your job as the author is to define the servers in JSON. That definition goes in one of two locations: a file named `.mcp.json` at the plugin root, or inline in the plugin manifest, `plugin.json`. Note the placement of the first option: `.mcp.json` belongs at the root of the plugin, while the manifest itself lives at `.claude-plugin/plugin.json`.